The setup token option for a Claude Enterprise MCP tunnel leaves two certificate dates to follow, in two places. The certificate authority (CA) that setup created shows its expiry on the tunnel's page in claude.ai, and you must replace that CA before then. The server certificate's date is found in your install of the tunnel stack, where your job is to check that renewal runs.